**Q: I assume the Zoom S2S token request puts the client ID and secret in the POST body next to the account ID. Is that how the Zoom plugin's example does it?**

It doesn't. In the Zoom plugin's guide "Backend Automation with Server-to-Server OAuth" (anthropics/knowledge-work-plugins), the body carries only the grant type and the Account ID. The Client ID and Client Secret are joined as `CLIENT_ID:CLIENT_SECRET`, base64-encoded, and sent in an `Authorization: Basic` header on a POST to `https://zoom.us/oauth/token`:

```javascript
const response = await axios.post(
  'https://zoom.us/oauth/token',
  'grant_type=account_credentials&account_id=' + ACCOUNT_ID,
  {
    headers: {
      'Authorization': 'Basic ' + Buffer.from(`${CLIENT_ID}:${CLIENT_SECRET}`).toString('base64')
    }
  }
);
```

The response provides `access_token`, the token itself, and `expires_in`, its lifetime. The example reads them as `response.data.access_token` and `response.data.expires_in`.